**Our hospital is on a HIPAA-ready Claude Enterprise plan. I assumed we'd need zero data retention before Claude Code on staff laptops could fall under Anthropic's BAA. Is that still how it works?**

No. Anthropic announced that on HIPAA-ready Claude Enterprise plans, Claude Code and Claude Cowork running locally on a member's own computer can now be covered under its business associate agreement (BAA) without zero data retention. Coverage is not automatic. It is available on request to organizations that have an Anthropic account team, and it applies to the local modes of the two tools on the conditions Anthropic sets out.